For months, a rule in Marcus's organization stopped sessions from sending requests whose tenant header named the production account. After a colleague tightened what the company's proxy reports to Anthropic, those requests started going through.

The cause is an interaction between redaction in the self-hosted Agent Proxy and Claude Tag bundle rules. Redaction keeps a header value, or on a best-effort basis a query value, out of the check, the request description the proxy sends Anthropic before forwarding. A Claude Tag bundle rule that blocks requests by comparing a value stops matching once that value is redacted. The colleague had redacted the tenant header, so the rule no longer matched.

If Marcus wants the rule to keep blocking, the tenant header has to stay unredacted. Before redacting any other value, his team should check whether a blocking rule in a bundle compares it.